**New to this. When Claude works with an external website or tool in my app, whose retention rules apply to that data?**

The data that the outside service processes falls under that service's own practices. Anthropic's Legacy zero data retention (Legacy ZDR) arrangement concerns what Anthropic stores: no prompts or responses at rest after the Claude API response is returned, except where needed to comply with law or combat misuse. It does not cover data processed by third-party websites, tools, or other integrations.

Some of those services may have similar offerings, but an agreement with Anthropic tells you nothing about them. Review the data handling practices of each integration individually.